**Briefing: the Community general session at Code w/ Claude 2026 San Francisco**

Code w/ Claude is Anthropic's developer conference. One of the sessions on the program of its 2026 San Francisco edition was titled "Community general session," and Anthropic's listing for it on claude.com gives these details:

| Field | Listed value |
|---|---|
| Session | Community general session |
| City | San Francisco, USA |
| Date | May 7, 2026 |
| Time | 09:30AM – 09:45AM |
| Speaker(s) | Boris Cherny, Anthropic |

The scheduled slot was a short one. A start at 09:30AM and a finish at 09:45AM left fifteen minutes for the session on the morning of May 7, 2026. Boris Cherny is the one person named in the speaker field, and the affiliation shown beside his name is Anthropic, the company whose conference it was.

The listing also points to recordings from the San Francisco event. Under the line "Anthropic's developer conference, recorded," Anthropic describes the material this way: "Keynotes, demos, and conversations with the teams behind Claude. Recorded at Code w/ Claude 2026 San Francisco and ready to replay." That description names three kinds of content, namely keynotes, demos and conversations with the teams behind Claude, and it says that all three were captured at the San Francisco conference and can be played back.